An auto-parts distributor runs one original server and two more added from it, all on Docker Compose, so that Claude Enterprise can search part numbers. Wrong settings have turned up, and the engineer needs to know how much to redo.

With a Claude Enterprise MCP tunnel whose server certificate setup issues, an added host is always fixed the same way: correct its `.env`, store a connect token if the ID is new, and copy the first host's certificate to it. The copy applies the change.

The scope depends on where the wrong value is. If only an added host has it, skip removing the stored domain and running setup, and copy the certificate to that host only. Otherwise, begin on the first host: remove the stored domain, run setup immediately, and apply the change. Then correct each host added from it and copy the new certificate to those hosts.